**Q: After the Zoom plugin's example creates a meeting, I get both the join link and the start link back, plus the password, don't I?**

A: You do. In the "User and Meeting Creation Chain" use case of the Zoom plugin (Anthropic's knowledge-work-plugins repository), `createMeetingForUser` copies eight fields from Zoom's meeting-creation response into the object it returns: `id`, `topic`, `start_time`, `join_url`, `start_url`, `password`, `host_id` and `host_email`.

```javascript
return {
  id: response.data.id,
  topic: response.data.topic,
  start_time: response.data.start_time,
  join_url: response.data.join_url,
  start_url: response.data.start_url,
  password: response.data.password,
  host_id: response.data.host_id,
  host_email: response.data.host_email
};
```

Along with both URLs and the password, the result identifies the host by ID and by email.